Jonas wrote a thin proxy for Claude at his manufacturing company. It copies all incoming headers, appends the requested path to the base URL of the parts database, attaches a service key and sends the call along.

For a Claude Tag gateway, the service you run between Claude and your internal systems, that design has two faults. Copying the headers passes the Claude Tag identity token downstream, which must never happen. Jonas has to replace the `Authorization` header with his own credential.

The path is also untrusted input. Before attaching his credential, the gateway must examine the exact address it is about to call and confirm two things: that the address still points at his own service, and that the service will read it as a route this agent (Claude's identity in one Slack channel) may use. The credential is added only after both checks pass.